In the `rfq-to-quote` skill of Claude for Manufacturing, a customer's later answers re-enter the chain at step 2, the extraction into the intake form, and not at step 5. The gaps register then shrinks, and step 5 re-scores the bid/no-bid. An inquiry that receives no answer is marked stale; it is never cancelled and never declined. The stale clock starts when the estimator says the questions have been sent and `questions_sent_at` is recorded.